A hobbyist has written a console program that signs in to Zoom on Windows. It sends the token, then sleeps in a loop, and the reply never seems to come. The Zoom plugin's Windows Meeting SDK authentication guide, in Anthropic's knowledge-work-plugins repository, marks one step as critical: processing Windows messages so that SDK callbacks such as `onAuthenticationReturn` get through. While the app waits, the guide's example runs this message loop on every pass:

```cpp
MSG msg;
while (PeekMessage(&msg, NULL, 0, 0, PM_REMOVE)) {
    TranslateMessage(&msg);
    DispatchMessage(&msg);
}
```

The example places the loop inside its waiting function, after `SDKAuth` has been called, with the comment "CRITICAL: Process Windows messages for SDK callbacks!" The hobbyist's fix is to put these lines inside his own waiting loop, ahead of the sleep.